Twenty-nine minutes is the longest server timeout to request on Claude Models on Google Cloud (Anthropic managed) when using Resumable Messages, which is in beta, and fifteen is the shortest. Values from 30 to 60 fall within the general limits, yet they don't come before the 30-minute point at which the platform can end a request and leave no token for resuming it. A turn that wants a short interval between pauses could use the minimum, set through the top-level `server_timeout_minutes` field:

```json
{
  "server_timeout_minutes": 15
}
```